Days of healthcare work now shrink to minutes, Anthropic claims on its healthcare solutions page. The process it describes has two steps: an organization's records and policies are reviewed, and the user is then shown where the answers came from. Anthropic says the system doing this review grasps how complex medical coding, payer rules and clinical decisions are. That system is Claude, and the days-to-minutes comparison is Anthropic's own claim.